A logistics startup already runs one hosted agent that reconciles shipping invoices. A developer is now adding a second agent that summarizes carrier delays, and his setup script is about to define a whole new sandbox by copying the first one's settings under a different name.

That copy may be unnecessary. Claude Managed Agents keeps two things separate: the agent config (tools, skills, model and system prompt) and the environment config, which describes the sandbox where tools execute. Environments are shared across agents, so one environment can serve both the invoice agent and the delay agent.

Before creating anything, he should check for an existing environment and see whether it suits the new job, including whether its networking choice reaches the hosts the delay agent needs. If it does, the new agent's sessions (its individual runs) can use that environment.